Two questions come up for every input to an MCP prompt: what is it for, and must it be supplied? In the Model Context Protocol's 2026-07-28 schema, a `PromptArgument` answers the first with human-readable text in its `description` string and the second with its `required` boolean. A server may leave out either field, since both are optional in the interface.

```typescript
description?: string;
required?: boolean;
```